Section 8, "Notification," is the final section of the Individual Contributor License Agreement v2.2 for the Anthropic SDK for Rust. In it, a contributor agrees to notify Anthropic, PBC of any facts or circumstances they become aware of that would make their representations inaccurate in any respect. Those representations are statements the contributor makes in the agreement, for example that they are legally entitled to grant the license and that each Contribution is their original creation.